**Glossary: credentials and identifiers in the Claude API TypeScript SDK**

Keys, workspaces and two kinds of profile all appear near the start of a Claude API program. Their names overlap, and each goes in a different place.

**Environment credential.** `new Anthropic()`, called with nothing in the parentheses, resolves a credential from `ANTHROPIC_API_KEY`, or `ANTHROPIC_AUTH_TOKEN`, or a login profile. Local development should rely on this default so that no key is hardcoded.

**Login profile.** The profile produced by `ant auth login`. It is one of the credentials that the argument-free client picks up.

**`apiKey`.** A constructor option, as in `new Anthropic({ apiKey: "your-api-key" })`, reserved for situations where the program must inject a specific key.

**Workspace ID.** A value of the form `wrkspc_...`. When an API key is not scoped to one workspace, this ID is sent in the `anthropic-workspace-id` header, configured on the client:

```typescript
const client = new Anthropic({ defaultHeaders: { "anthropic-workspace-id": "wrkspc_..." } });
```

**User profile.** A resource handled through `client.userProfiles`, a non-beta namespace. Its calls are `.create(...)`, `.retrieve(id)` and `.list()`. Despite the shared word, it is separate from the login profile that authenticates the client.

**`user_profile_id`.** A parameter of `client.messages.create`. Its value is the profile id that the user profiles API returned, for instance from `client.userProfiles.create(...)`. Unlike the workspace header above, which is set in the constructor, it is written into the message request:

```typescript
// profileId holds the id returned by client.userProfiles.create(...)
const response = await client.messages.create({
  model: "claude-opus-5-6",
  max_tokens: 16000,
  user_profile_id: profileId,
  messages: [{ role: "user", content: "What is the capital of France?" }],
});
```